Patricia's agency bought Claude seats, and as the new organization owner in Claude for government she has set aside an afternoon to build access levels and tune them. She is also concerned that the billing account shows no credits.

Neither point requires action. When an agency buys seats, Anthropic sets up its seat tiers, the bundles that determine which Claude models a user may access and how much the user may spend. These are Anthropic-managed tiers, and the organization doesn't need to create any. Patricia can't delete an Anthropic-managed tier or change what it allows, and its spend limits aren't shown. These tiers don't draw from credits, so people on them keep working while the billing account has none. To start new members on one, she goes to **People > Tiers**, opens the tier, selects **New members start here**, and clicks **Save**.